Environment variables are easy to overlook when you convert addresses to HTTPS ahead of an upgrade to self-hosted Claude Managed Agents 0.20.0 from 0.17.0 or earlier. A secret manager reached over plain HTTP keeps the new release from starting, and that includes an address held in a variable like `AWS_ENDPOINT_URL`, which must use `https://`. The issuer falls under the same rule, with its own steps for moving to HTTPS, whenever `issuer_url` starts with `http://`.